A platform engineer at an automotive parts maker likes to learn a setup flow by clicking through it once and reverting afterward. His company was approved through the vendor of its Claude-based meeting notes tool, and he plans the same trial run.

That habit is risky here. In setup for Enterprise Frontier Safeguards (EFS, in beta) in the Verification Portal, Anthropic's site for applying to programs, the company can't undo some choices by itself. Examples include:

* linking another of the company's organizations
* selecting **Customer use** when asked how an organization is used
* accepting the terms

He treats the first pass as the real one. Before starting, he reads what getting access changes, agrees with colleagues on which organizations to link, and checks each one against the setup guide's definitions of internal use and customer use.